**Need a working TypeScript snippet: big document, Claude API, caching on.**

This request uses automatic prompt caching with `claude-opus-5-6`. The variable `largeDocumentText` holds your document, for example 50KB of context, and goes in the `system` prompt.

```typescript
import Anthropic from "@anthropic-ai/sdk";

const client = new Anthropic();

const response = await client.messages.create({
  model: "claude-opus-5-6",
  max_tokens: 16000,
  cache_control: { type: "ephemeral" },
  system: largeDocumentText,
  messages: [{ role: "user", content: "Summarize the key points" }],
});
```

The line that enables caching is the top-level `cache_control: { type: "ephemeral" }`, which tells the API to cache the last cacheable block. Savings begin after the first request, which is charged at full cost, and they apply to the cached portion of the prompt.